Who, what, when, where and why all belong in the lead paragraph of a press release that Claude drafts with Anthropic's marketing plugin. The company boilerplate and media contact appear as placeholders, and supporting quotes come as placeholder guidance. A headline that follows press release conventions, a dateline and location, and standard press release formatting complete the requirements, which are stated in the draft-content skill of the GitHub repository anthropics/knowledge-work-plugins.